**Q: I'm going to the Picking the Right Model workshop, but my team hasn't built an eval yet. Is there something I can use to follow along?**

Yes. Anthropic's anthropics/cwc-workshops GitHub repository includes `rightmodel/TAU_BENCH_SETUP.md`, a setup guide written for attendees of the Picking the Right Model workshop who have no eval of their own. It walks through installing τ-bench, Sierra's open-source benchmark for agentic tool use, so that you have a stand-in eval for the sweep exercise, in which an eval is run across models and inference parameters. Attendees who already have an eval skip that file entirely. They point the workshop's Claude Code skill, `eval-audit-and-sweep`, at their own code instead.